**Q: How does the pitch-deck skill in Anthropic's Pitch Agent plugin guard against half-filled templates? I once got a deck from a colleague with a bracketed placeholder still on a slide.**

The Content Mapping part of its Final Quality Checklist addresses that case. The skill, found in the anthropics/financial-services repository, fills investment banking PowerPoint templates, and before delivery it calls for four checks. Every template section must be populated with appropriate data. No `[bracket]` placeholder text may remain, which covers strings like "[Insert data here]". All source citations must be included in footnotes. Finally, footnote numbers (¹²³) must have corresponding entries in the Notes line, the footnote line that holds numbered remarks. For leftover brackets, the skill's stated fix is to search for and replace all placeholders.